# Editing exercise: claims that the Security posture data cannot support

The draft sentences below summarize a response from the Compliance API endpoint `GET /v1/compliance/organizations/{organization_id}/security_posture`, where each control has a `rating` and a more detailed `status`. Each draft overstates, and each revision stays within the data.

**Draft:** "Fifteen controls meet their recommended values."
**Revision:** "Fifteen controls are rated `passed`, three of them through an accepted risk."
A control with an accepted risk in effect always gets the `passed` rating. Its status is `failed_check_accepted_risk` for an automatic check or `attested_accepted_risk` for a manual control.

**Draft:** "The other four are informational."
**Revision:** "Four are rated `descriptive`, and one of those could not be read."
The status `not_evaluated` marks an unreadable control, and the rating alone conceals it.

**Draft:** "Nobody left a comment on any attestation."
**Revision:** "Comments are not returned by the API; see the Security posture page."
The endpoint sets every `comment` to `null` and reports `comments_status` as `not_enabled` or `not_permitted`, even if the page shows a comment. The schema's `available` value would mean that comments were read, so that `null` indicates none or one saved moments ago, but the endpoint does not return it.

**Draft:** "These are the results stored behind the Security posture page."
**Revision:** "These results were evaluated for our request."
A request evaluates all controls anew, and a page load does so separately. A setting that changes between them, or that fails to be read for just one, makes the figures diverge.

**Draft:** "A control missing from the list has passed."
**Revision:** "One control listed last week is absent, and its result is unknown."
The response omits some controls that the page counts and does not name them. Matching `id` values against earlier responses finds only those that were listed before.